**Q: My Claude Managed Agents loop blocks on a terminal prompt whenever a custom tool call needs approval. Fine for a prototype, but what are the downsides with workflow runs?**

There are two. First, a loop that handles one call at a time makes every other call wait while someone approves the current one. A workflow run (beta) has agents working in separate session threads, so other calls can arrive meanwhile.

Second, the call can close while the prompt is open, for example after an interrupt or when the server archives the thread that made it. A client built this way still runs the tool once the person approves. The late `user.custom_tool_result` can then be refused, which the Python SDK raises as `anthropic.BadRequestError`, but the tool has already run.